`claude-plugins-official` is the name of Anthropic's official plugin marketplace for Claude Code. It is a catalog of plugins kept in the `anthropics/claude-plugins-official` repository on GitHub. When you install one of its plugins from inside a Claude Code session, you write the plugin's name, then `@`, then the marketplace's name. Installing the `commit-commands` plugin looks like this:

```
/plugin install commit-commands@claude-plugins-official
```